Lena, a backend developer, changes a value in her own Claude Code settings file, restarts, and sees no difference. She signed in to her employer's organization from the terminal earlier that week.

If her administrator set that value in the Enterprise Admin Console, which Claude Desktop third-party (3P) organizations can use to manage Claude Code, the console's value wins. Claude Code can get settings from three places, from lowest to highest priority:

1. The developer's own settings files.
2. The console settings, which arrive when the developer signs in to the organization.
3. The computer's Claude Code managed settings: a `managed-settings.json` file, an MDM profile on macOS, or a registry policy on Windows.

While Lena is signed in, her files can't override the console, so the change has to come from her administrator. Managed settings on her computer would rank above both and, unless they name the organization, make Claude Code ignore the console.